The best practices in plugin-dev's mcp-integration skill cover connections, credentials and documentation for Claude Code plugins that use Model Context Protocol (MCP) servers. Authors are told to use secure connections (HTTPS/WSS) and not HTTP, never to commit credentials to git, and to document both the required environment variables and the setup. A secure server address from the skill looks like this:

```json
"url": "https://mcp.example.com/sse"
```